**Q: No warehouse connection here. So `/analyze` from the Data Analyst plugin is useless to me, right?**

That's mistaken. The `/analyze` skill in Anthropic's Data Analyst plugin has a path for the case where no data warehouse is connected. It tells Claude to ask you for data in one of three ways: paste query results directly, upload a CSV or Excel file, or describe your schema so that Claude can write queries for you to run yourself.

When the queries are written for manual execution, Claude is told to use the `sql-queries` skill for dialect-specific best practices. Once you have provided the data, Claude proceeds with the analysis.